# Session log: one tool, two sets of rules

The log below follows an imagined session of Anthropic's Python orchestration mode example, which runs `claude-opus-5-6` at `xhigh` effort on the Claude API. The mode is switched by mid-conversation system messages, available only on the models and platforms that support them. Each entry states what the description of the custom `Workflow` tool instructs.

**Turn 1, mode off.** The user asks, "Why is the import job slow?" `Workflow` is opt-in: it requires an explicit request for a workflow or a system message confirming the mode. Neither exists, so no fan-out is permitted.

**Turn 2, mode off.** "Run a workflow on this." The explicit request satisfies the rule.

**Turn 3.** A system message announces that orchestration mode is on. The opt-in is now standing, meaning a workflow is authored and run for each substantive task by default, with a lean toward verifying findings adversarially.

**Turn 4, mode on.** "Redesign the import job." The suggested default is hybrid: scout inline to find the work-list, then fan out over it. The tool input has one required field, `subtasks`, an array of strings:

```json
{"subtasks": [
  "Trace how the import job reads its input files.",
  "Examine how the import job batches database writes."
]}
```

Each string is an independent prompt run as a parallel agent, and the results are then collected. A redesign also suits multiphase sequencing, in which understand, design, implement and review are separate `Workflow` calls with results read between them.

**Turn 5, mode on.** "Thanks. Rename `tmp` to `rows` here." Conversational turns and trivial mechanical edits are the two cases for solo work.

**Turn 6.** A system message turns the mode off, and the rule from turn 1 applies again.